# How a tool definition becomes a function inside Claude's code

Programmatic tool calling is a Claude API feature in which Claude writes code that runs in a code execution container and calls the developer's tools from there. It needs the code execution tool at version `code_execution_20260120` or later and a supported model such as `claude-opus-5-6`. Claude Haiku 4.5 accepts that tool version but does not support the feature.

A tool meant for use from code has four fields: `name`, `description`, `input_schema` and `allowed_callers`.

```json
{
  "name": "query_database",
  "description": "Execute a SQL query against the sales database. Returns a list of rows as JSON objects.",
  "input_schema": {
    "type": "object",
    "properties": {
      "sql": {"type": "string", "description": "SQL query to execute"}
    },
    "required": ["sql"]
  },
  "allowed_callers": ["code_execution_20260120"]
}
```

The second sentence of the description tells Claude what format comes back. The `allowed_callers` value strongly guides Claude toward calling from code, but it is not a security boundary, and the client should still be able to handle a direct `tool_use`.

In the Python that Claude writes, the tool's name becomes an awaited function, and the input is one dict:

```python
rows = json.loads(await query_database({"sql": "<sql>"}))
```

The parsing step is there because the client delivers its answer as a string. It sends a user message whose `tool_use_id` equals the `id` of the programmatic `tool_use` block:

```python
{"role": "user", "content": [{"type": "tool_result", "tool_use_id": "toolu_def456",
  "content": '[{"customer_id": "C1", "revenue": 45000}, ...]'}]}
```

That string goes to the running code, where `json.loads(...)` turns it into rows. Token savings in batch workloads come from this arrangement: the script works through large result sets first, and Claude receives the aggregated conclusion instead of the raw data.